Customer-managed keys are an optional part of offering Enterprise Frontier Safeguards (EFS) on Claude Platform, and access to them can arrive a day after EFS access. To use its own key or a customer's, a company selects **Organization** on the Claude Console's Data retention page and waits for **Encryption keys** to appear. Only then does it register the key or create the workspace. If a day passes without it, the company asks its account team or contacts support.